**Worked example: turning a workflow run's end into a log line (Python)**

A team reviews contracts with Claude Managed Agents (beta, header `managed-agents-2026-04-01`). Its agent starts dynamic workflow runs, in which a workflow's code spreads work over session threads. The team wants one log line per finished run. The function below takes a `workflow_run.status_ended` event already parsed into a dict.

```python
def describe_end(event):
    run, result = event["workflow_run_id"], event["result"]
    kind = result["type"]
    if kind == "completed":
        return f"{run}: workflow finished; quality not yet judged"
    if kind == "stopped":
        return f"{run}: stopped by the agent or by session archival"
    if kind != "error":
        return f"{run}: ended another way ({kind})"
    err = result["error"]
    labels = {
        "timeout_error": "run lifetime passed",
        "thread_limit_error": "over the run's thread limit",
        "program_error": "workflow failed",
        "unknown_error": "server-side stop or further limit",
    }
    return f"{run}: {labels.get(err['type'], 'failure')}: {err['message']}"
```

The function branches on `result.type` before anything else, because `result.error` exists only on an `error` result and the event has no `error` field at its top level. Logging `message` is safe: the server writes it as one short sentence holding no content from the run. Both fallbacks are needed, since result types and error types can each gain values.

Two labels cover several causes. `unknown_error` means the server couldn't continue the run, the run exceeded one of the server's further limits on a workflow, or the session terminated on an unrecoverable error. `program_error` means the workflow's code failed, it broke a workflow rule that is not a limit, or it let a failure on a thread, or in creating one, end the run.

Suppose an MCP server fails. That is reported as `session.error` on the failing thread's stream and doesn't end the run on its own. Only if a run thread fails as a result and the workflow lets that end the run does the log show `program_error`, which can't tell a dependency failure from a bug in the workflow's code.